**If the customer pays under Linked billing, how does Anthropic know which customer a given request belongs to? All my traffic leaves the same servers.**

The request names the customer's user profile. In Linked billing, which is in beta on the Claude API, your back end authenticates every billed request as your own operator service account, so the caller is always you. The payer is identified separately: a billed request carries the ID of a user profile, the record in your organization that stands for that customer, such as `uprof_01HV9Z`. Anthropic reads that ID to decide whom to bill. One service account can therefore send traffic for many customers, as long as each request names the right profile.